**Q: Inherited this Python snippet for Claude Managed Agents and I'm not sure what the resulting session actually runs with. Can someone walk me through it?**

```python
session = client.beta.sessions.create(
    agent={
        "type": "agent_with_overrides",
        "id": agent.id,
        "model": "claude-opus-5-6",
        "system": None,
    },
    environment_id=environment_id,
)
```

It starts a session from an existing agent with two changes that apply to this session only. No `version` is given, so the base is the agent's latest version. The model is replaced by `claude-opus-5-6`, and `"system": None` clears the system prompt. The omitted fields, `tools`, `mcp_servers` and `skills`, are inherited from the agent.

Since a `model` override replaces the agent's whole `model` object, the session runs at the default effort level of `claude-opus-5-6` and follows the workspace's default inference geo, whatever the agent had set.